**Pointing a plugin eval grader at something other than the reply**

Unless configured otherwise, `regex` and `llm` graders in a Claude Code plugin eval examine Claude's final response text, the value called `last_message`. A check on how Claude used a mocked MCP tool, including each call's input and the answer the mock gave, uses `mock_calls` instead. The other choices are `trace`, `files`, and `{ source: file, path: <path> }`. The values are shared, but the key differs by grader type: write `focus` for an `llm` grader and `target` for a `regex` grader. Plugin evals run on Claude Code v2.1.269 or later.